**Two grounds for adapting advice from the advisor tool**

The advice-handling block that Anthropic suggests for Claude's advisor tool (beta, `advisor_20260301`) starts with "Give the advice serious weight." It names two cases in which the executor model adapts what the stronger advisor model said: a step it followed fails empirically, or primary-source evidence such as a file or a paper contradicts a specific claim. A passing self-test is not among them. The block reads such a pass as evidence that the test doesn't check what the advice is checking.